**Saving MCP tunnel logs on Docker Compose during a compromise**

*New to this. Our Claude Enterprise MCP tunnel runs on Docker Compose. How do I capture the logs, and could I miss any?*

From the install's deployment directory, run:

```bash
(umask 077; docker compose logs --timestamps > ~/tunnel-logs.txt)
```

Other Compose projects may have been started from the same directory. List them with `docker compose ls -a`, then repeat the command for each one with `-p <name>` placed before `logs` and a different file name:

```bash
(umask 077; docker compose -p <name> logs --timestamps > ~/tunnel-logs-2.txt)
```

Spend 1 minute at most on this. The files can hold sensitive data, so copy them to a safe system without delaying the stack shutdown.